**Q: If I turn on "Update when you move" for one Claude widget, does it switch on for all my location widgets?**

It depends on your Claude app version. In versions before 1.261218, it applies to all of your location widgets. From that version on, it applies only to the widget where you turn it on.

The setting makes a custom widget in Claude for iOS (beta on Pro, Max, and Ultra) update as you move around. When you enable it, iOS asks to always allow location, and the widget can then access your location in the background. You can change that permission in iOS Settings whenever you want.